To switch models while working with Claude in a Google Doc, Sheet, or Slides deck, open the model selector at the bottom of the sidebar. The list matches what your plan gives you in Claude. For members of an organization, the available models, along with connectors and skills, come from settings that the beta Claude for Google Workspace extension inherits from the Claude organization. The people who set them are the organization's Claude admins.